**Sending each user group to an in-region endpoint**

Getting users in the EU, the UK, and Asia/Pacific to call an inference endpoint in their own region is possible on both Amazon Bedrock and Google Cloud's Agent Platform, which offer Claude models in those regions. The up-to-date region list is in each provider's model-availability documentation. In Claude Desktop on third-party (3P), the mode that routes inference through a configured provider, the way for a multi-region organization to do this is to deploy separate MDM (device management) configuration profiles, one per geography.